**Q: I've been refining an Agent Skill for a while and it's all instructions, no code. How do I know when it's worth adding a script?**

Compare the agent's execution traces, the records of the steps it took, across your test cases as you iterate. Look for logic that the agent reinvents independently on each run. Typical examples are building charts, parsing a specific format, and validating output. When the same logic keeps being rebuilt, that is the signal to write a tested script once and bundle it in the skill's `scripts/` directory. If the traces for several test cases each show the agent writing its own parser for the same file format, for instance, that parser is the script to bundle.